# How to remove, delete, or report a widget made with Claude for iOS

These steps apply to custom widgets that Claude builds in a chat (beta on Pro, Max, and Ultra plans; iPhone and iPad). Each widget can be opened in Artifacts in the Claude app. Some widgets are fed by a scheduled task, a job Claude sets up for content such as a morning digest.

## Take it off the Home Screen
1. Touch and hold the widget.
2. Tap "Remove Widget."
3. Tap "Remove."

The widget still exists afterward, and its scheduled task may continue to run.

## Delete it
1. Open the widget in Artifacts.
2. Tap the three-dot menu "···."
3. Tap "Delete."

Read the alert before you confirm. When it names a scheduled task, that task and its past runs are deleted with the widget, and chats from those runs can be deleted as well. If you delete the artifact from somewhere else, go to Scheduled and delete its task there too.

## Confirm that the task stopped
Signing out or deleting the Claude app may leave the task running. Asking Claude to stop it, deleting it under Scheduled, or deleting the widget stops it. The exception is a task in a project or a task you made yourself, which deleting the widget doesn't stop.

## Report it
Open the widget in Artifacts, or tap it on the Home Screen anywhere outside its buttons. Tap "···" and then "Report content."

## What deletion leaves behind
Requests the widget already sent to Claude, safety checks included, are kept under Anthropic's data retention practices even after the widget is gone.